**I was told every Claude Code managed key works the same no matter how it's delivered. Any exceptions I should watch for?**

Most keys do carry across every delivery mechanism for managed settings (the organization-deployed policy), but a few are tied to particular sources. They fall into three groups:

* **Delivery controls**: `policyHelper`, `wslInheritsWindowsSettings`, and `managedSourcesBehavior`
* **Gateway login keys**: `forceLoginGatewayUrl`, `gatewayInternalNetworks`, `inferenceIdpOidc`, and the `"gateway"` value of `forceLoginMethod`
* **Sign-in keys**: `enforceAnthropicSignIn` and `allowedAdminConsoleOrgUUIDs`

For `forceLoginMethod`, it is specifically the `"gateway"` value that belongs on this list. Before deploying any of these, read the Scope line in the key's settings reference entry, which says which sources it is tied to.